**The grader returned `failed` because my rubric contradicted my description. Do I have to start a brand-new session and lose everything the agent did?**

You can stay where you are. In Claude Managed Agents (beta), `failed` is one of the terminal outcome results, along with `satisfied`, `max_iterations_reached` and `interrupted`, and a terminal result ends the outcome without ending the session's usefulness.

From there you have two options in the same session. You can continue conversationally with a `user.message`, for instance to ask what has been built so far. Or you can fix the contradiction and send a fresh `user.define_outcome` with a description and rubric that agree. The session keeps its history across chained outcomes, so the earlier work carries forward. Only one outcome runs at a time, and the previous one has already ended here.